**What scripts in a Claude skill can handle**

Scripts, the executable code files Claude runs as part of a Claude skill, cover several kinds of work. Data work includes cleaning data, running calculations, and creating charts or dashboards. Document work means file processing such as batch editing and applying formatting. Integrations connect the skill to other tools, for example fetching data from external sources. Media processing transforms images, edits videos, and generates audio.